**One container, several turns: how the `Container` field changes in the Anthropic Go SDK**

Claude's code execution tool works with a container, and a Messages API request can name an earlier container so that later work continues there. The Go SDK expresses this through the `Container` field of `anthropic.MessageNewParams`, whose type is the union `anthropic.MessageCreateParamsContainerUnion`. The union has two variants, and the deciding question is whether the conversation uses Agent Skills, such as Anthropic's `pptx` skill for presentations.

Without skills, a bare id is enough. A program that wants the files from one request to be present in the next, or that continues after a `pause_turn`, returns the id through `OfString`:

```go
Container: anthropic.MessageCreateParamsContainerUnion{OfString: anthropic.String(id)},
```

With skills, the variant is `OfContainers` on every turn. The first request uses it to load the skills. A later request repeats the same `Skills` list and places the id next to it:

```go
// next is an anthropic.MessageNewParams
next.Container = anthropic.MessageCreateParamsContainerUnion{
    OfContainers: &anthropic.ContainerParams{Skills: skills},
}
if response.Container.ID != "" {
    next.Container.OfContainers.ID = anthropic.String(response.Container.ID)
}
```

The `if` matters because `response.Container.ID` is the empty string whenever the response has no container.

| Situation | Variant | Contents |
|---|---|---|
| First turn, skills in use | `OfContainers` | `Skills` |
| Later turn, skills in use | `OfContainers` | same `Skills` plus `ID` |
| Later turn, no skills | `OfString` | the id |

All three rows go through the regular `client.Messages.New`, since neither variant is beta.